# Measuring Prompt Cache Hits in the Claude API Python SDK

Prompt caching lets the Claude API reuse the opening part of a request, called the prefix, so that large repeated context costs less. Caching is a prefix match: a change to any byte in the prefix invalidates everything after it. The way to tell whether caching works is to read the `usage` object on each response.

```python
import anthropic

client = anthropic.Anthropic()

response = client.messages.create(
    model="claude-opus-5-6",
    max_tokens=16000,
    cache_control={"type": "ephemeral"},
    system="You are an expert on this large document...",
    messages=[{"role": "user", "content": "Summarize the key points"}]
)

print(response.usage.cache_creation_input_tokens)
print(response.usage.cache_read_input_tokens)
print(response.usage.input_tokens)
```

The three counters describe three differently priced groups of input. `cache_creation_input_tokens` counts tokens written to the cache, at about 1.25x cost. `cache_read_input_tokens` counts tokens served from the cache, at a reduced price that differs by model. `input_tokens` counts uncached tokens, which are charged at full cost.

When repeated requests should share an identical prefix and `cache_read_input_tokens` stays at zero, a silent invalidator is at work, meaning something alters the prefix between calls. The usual suspects are `datetime.now()` or a UUID in the system prompt, `json.dumps()` output with unsorted keys, and a tool set that differs from one request to the next.

These counters belong to a response, so a rejected call needs separate handling. On Claude Opus 5.6, for example, adding `thinking={"type": "disabled"}` or a thinking budget to the request above returns a 400, because thinking is always on for that model. The Python SDK reports bad requests as `anthropic.BadRequestError`, with the details in `e.message`.